More than 40,000 airfields around the world are searchable through one plugin in the Claude marketplace, by the count given in that plugin's listing. A user who knows an airfield's ICAO identifier can search with it, and someone who knows only the name or the city can use that instead. Geo searches are offered as well. The plugin is Airfield Directory, which is meant for general aviation pilots.